# One shared device in the iOS Simulator pane

The iOS Simulator pane in Claude Code Desktop, in public beta on macOS, gives you and Claude control of the same simulated device. Your taps therefore change the app state that Claude sees. To have Claude check a specific screen, tap through to that screen and then ask. Hold off on tapping while the **Claude is using this device** badge shows, so the result reflects the app rather than your input.